Balancing what a Claude API request costs against the quality of its answer is handled in C# by using two settings together. One is the effort level, nested under `OutputConfig` because the request has no top-level property for it. The other is adaptive thinking, which the SDK enables when `Thinking` is set to `new ThinkingConfigAdaptive()`.

```csharp
OutputConfig = new OutputConfig { Effort = Effort.Medium },
Thinking = new ThinkingConfigAdaptive(),
```